A surf forecast app has a main agent tuned to one coastal town, and it calls a tide-chart helper. The developer has been pasting the same town and the same page-length limit into every helper, assuming that a blank setting means none applies.

The copying is unnecessary in a Claude Managed Agents multiagent session (beta, header `managed-agents-2026-04-01`). `user_location` localizes `web_search` results, and `max_content_tokens` caps how much `web_fetch` page content enters the context. A thread that leaves either one unset takes the value from the agent that called it. If the caller has none, the thread uses the current configuration of the session's agent.

A value in the thread's own tool configuration beats both fallbacks. Should tide tables need longer pages, setting a larger `max_content_tokens` (a positive integer) on the helper alone overrides what it would have inherited.